**Worked Example: Restoring a Telemetry Destination That the Claude API Disabled**

An engineer notices that spans from the Claude API have stopped arriving at the organization's OpenTelemetry destination. This destination was registered through the beta Telemetry Destinations endpoints, so the engineer begins by retrieving it:

```
GET /v1/organizations/telemetry_destinations/{destination_id}
```

This call returns the destination's configuration, its state, and its most recent delivery results. Suppose the state is disabled and its `reason` is `sustained_failure`. That value shows that the API disabled the destination automatically. The other automatic reasons are `invalid_address` and `redirect`, while `caller` would have meant that a caller disabled it.

Next the engineer looks at the delivery results, which `BetaTelemetryDestinationDeliveryHealth` describes. These are the most recent results that the API records for the destination, and the engineer keeps in mind that the values can lag behind the latest deliveries.

After working on the receiving side, the engineer checks it without enabling anything, because a disabled destination can be tested:

```
POST /v1/organizations/telemetry_destinations/{destination_id}/test
```

Even if the test succeeds, the destination stays disabled. Testing changes neither the configuration, nor `state`, nor `delivery_health`.

The final step is an update that sets `state` to `enabled`:

```
POST /v1/organizations/telemetry_destinations/{destination_id}
```

Every automatic disable is reversible this way, whichever of the three automatic reasons applied. Had the engineer instead sent an update setting `disabled` on the already disabled destination, the reason would have remained `sustained_failure` rather than becoming `caller`.